All twelve sections of a drug study protocol are drafted, and a biotech project lead must decide whether to read them now, finish the document, or come back after talking to colleagues. The clinical-trial-protocol-skill from the anthropics/life-sciences repository offers those three paths in the Protocol Completion Menu it shows after Step 4:

```
1. 📄 Review Protocol in Artifact - click on the .md file above

2. 📄 Concatenate Final Protocol (Step 5)

3. ⏸️  Exit and Review Later
```

Option 1 pauses so she can open the section files, then waits for further instruction. Option 2 runs Step 5 by following `references/05-concatenate-protocol.md`, which joins all section files into the final protocol, and then shows the Final Summary. Option 3 exits with the message "✓ Protocol sections saved. You can resume with Step 5 anytime to concatenate."